Volunteers at a running club use a small tool that builds relay-race teams from pace times. Its answers come out hasty, and the developer wants the model to deliberate first. The tool calls an earlier Claude model, and the developer isn't sure which reasoning option applies to it.

Claude Platform has a special case of thinking made for earlier models, called extended thinking. The developer puts a fixed number of tokens in `budget_tokens` on every request, with `thinking.type` set to `"enabled"`. Claude thinks against that budget and only then begins its answer.

Its purpose is narrow. Extended thinking is needed only when the model lacks adaptive thinking, so the first step is to check whether the club's model accepts adaptive thinking and to use that if it does. Extended thinking is deprecated, and Claude 4.7 and later models answer it with a 400 error.